**To cut costs we prune old tool results from history before each Claude Fable 5.2 call. Any trick to make that play nicely with thinking blocks?**

No trick exists, so stop doing it. The Claude API's preserved-thinking check requires the history before a `thinking` block to match what produced it, and your pruning is a tier 4 ("stop") cause with no workaround. That tier covers prefix surgery to save cost, such as snipping, pruning old tool results or removing content after a cache breakpoint. A missing predecessor and an unrecorded strip-and-retry also belong there. One exception to leaving history alone applies: a secret, personal data or injected text should still be removed.